`--plugin-dir` is a Claude Code flag, passed when you start `claude` from your shell, that loads a plugin for one session. Its value is either the plugin's root directory or a `.zip` archive of that directory. The flag can be repeated to load several plugins. This command loads one plugin from a directory and a second from an archive:

```bash
claude --plugin-dir ./my-first-plugin --plugin-dir ./other-plugin.zip
```